Thinking, the Claude Platform feature that lets Claude work through a problem before it writes an answer, is available on every Claude model. The supported list runs from recent models such as `claude-opus-5-6` and `claude-sonnet-5-6` to `claude-haiku-4-5-20251001` and `claude-opus-4-5-20251101`. Availability is shared, but configuration is not. Each model has its own default, on or off, and its own set of values that it accepts in the `thinking` field of a Messages API request, so a value that one model takes may not be accepted by another.